Users of Dmitri's chess analysis site stare at a spinner while Claude thinks through a position. He streams responses with Ruby and wants to show a running count of how much thinking has happened, so he has been counting characters and dividing by a guessed constant.

The thinking-token-count beta fits this need. The Anthropic Ruby SDK added support for it in version 1.43.0, released on 2026-05-21. It provides estimated tokens in thinking block deltas when streaming, where a delta is one incremental piece of a block as it arrives.

Dmitri should upgrade to 1.43.0 or later and drive his progress display from those figures. Three conditions apply: the feature was added as a beta, it concerns streamed responses, and the numbers are estimates, so his interface should label them that way.